An animated GIF sent to the Claude API as image input is treated as a still picture: only its first frame is used. The GIF therefore counts as the same number of input tokens as a PNG of that first frame. Anthropic relied on this in its cache duration measurement, where the Claude Sonnet 5.5 runs sent a first-frame PNG in place of the one animated GIF used in the Claude Sonnet 5 runs.